# What can change later in a Claude Managed Agents vault setup

Some vault decisions in Claude Managed Agents are reversible with an update, and others are fixed when an object is created. A vault stores credentials for sessions. Each credential has a key that identifies it within the vault: `mcp_server_url` for an MCP credential, `secret_name` for an environment-variable credential.

| Item | Editable after creation? | Route to a different value |
|---|---|---|
| Secret values | Yes | Update the credential |
| `display_name` | Yes | Update the credential |
| `injection_location` | Yes, on environment-variable credentials | Update the credential |
| `mcp_server_url` | No | Archive, then create a new credential |
| `secret_name` | No | Archive, then create a new credential |
| `token_endpoint` | No | Archive, then create a new credential |
| `client_id` | No | Archive, then create a new credential |
| A session's `vault_ids` | No | Set it when creating a session |

Replacing a secret falls in the top half of the table, so a routine rotation needs no archiving.

Archiving has two effects: it purges the secret, and it frees the key. Have the secret available before you archive, because the replacement needs it. Order matters when the replacement keeps the same key, as when only `client_id` changes. Keys must be unique among a vault's active credentials, and creating the replacement while the original is still active returns a 409. A vault also holds at most 20 credentials.

The last row concerns sessions instead of credentials. Setting `vault_ids` through session update is not yet supported, and such a request is rejected.